# Troubleshooting: work is missing on a Claude Desktop device that migrated early

**Symptom.** A user whose device moved to the Enterprise Admin Console before Claude Desktop 5.11492.0 can't find some earlier work.

**Cause.** Releases before 5.11492.0 migrated fewer items. An update can bring some of them, not all.

**Precondition.** The **Automatically import earlier third-party sessions** switch must be on. It is under **Organization settings > Desktop 3P > Capabilities**, in **Claude.ai data import**. With the switch on, a device that migrated before one of the releases below gets that release's items the first time it starts that release or a later one.

| What the user reports | Release that brought it |
| --- | --- |
| Designs and slide decks aren't listed | 7.37095.0. Until then they stay on the device, unlisted. |
| Projects, scheduled tasks, or instructions are missing, and the user had no sessions | 5.1231.0 |
| Optional organization plugins are missing, and their marketplace is at the same repository or URL as before | 2.42304.0 |

**Side effect of the switch.** Turning it on reaches beyond the affected device. Devices that haven't migrated yet migrate too.

**Side effects of the 5.1231.0 items.** A user who recreated projects or scheduled tasks in the meantime sees each of them twice. If the migrated copy of a task was turned on, it runs in addition to the new task. The migrated copy can also arrive on **Auto** permission mode, unless `autoModeEnabled` is `false` at the time the device updates. Decide on that setting before the update, and ask the user to look for duplicate tasks afterward.